A running-coach chatbot logs workouts in short exchanges and occasionally has to redesign a whole marathon plan. Its developer wants that one turn to get more care than the rest, and the first attempt comes back as a 400 error. The bot uses Claude Haiku 5.5 and sends `thinking: {"type": "disabled"}`.

On supported platforms, Claude Haiku 5.5 can change effort, the setting for how much it thinks, in the middle of a conversation. This is done with an `output_config` on an individual message, and the prompt cache is preserved. The exception is disabled thinking: with it, a per-message `output_config.effort` at a different level returns the 400 error.

Varying effort turn by turn requires adaptive thinking. The developer drops the `thinking` field or sends `thinking: {"type": "adaptive"}`, and then sets the per-message level on the planning turn.